**A key script with messy output**

Olu, a DevOps engineer, has Claude Code fetch its key from a secrets vault through the `apiKeyHelper` setting, which names a command that Claude Code runs to obtain a key. After a vault update, the command prints a login banner along with the key. Olu expects Claude Code's invalid request header value error, which catches characters that HTTP headers can't carry.

That error doesn't appear, because an `apiKeyHelper` script's output never reaches the request header check. Claude Code validates the output when the script runs, and output that an HTTP header can't carry fails with `Your apiKeyHelper script is failing`. Before v2.1.227, Claude Code sent whatever the command printed, after trimming surrounding whitespace.

Olu runs the command directly in his shell. He fixes it to print only the key to stdout, as a single token of printable ASCII up to 16,384 characters, and to exit with code 0.